`UserSchema` and `UserPageSchema` are the Zod schemas that check upstream data in the mcp-builder skill's example for MCP (Model Context Protocol) TypeScript SDK v2, published by Anthropic. Responses are fetched as `unknown` and then parsed with `UserSchema.parse(raw)` or `UserPageSchema.parse(raw)`, which validates them and drops fields outside the schema. The `User` type is inferred from the schema.

```typescript
const UserSchema = z.object({
  id: z.string(),
  name: z.string(),
  email: z.string(),
  team: z.string().optional(),
  active: z.boolean()
});

type User = z.infer<typeof UserSchema>;

const UserPageSchema = z.object({
  users: z.array(UserSchema),
  total: z.number()
});
```